The data class pattern is one that the Anthropic Java SDK deliberately skips. Adding a new field to a data class is not backwards compatible, so each extra field would break compatibility. The SDK, which gives Java applications access to the Claude API, avoids introducing a breaking change every time one of its classes gains a field.